**The Helm commands in the Claude Enterprise MCP tunnel leak response say `mcp-tunnel`, but ours is called `tunnel-eu`. Run them as written?**

Substitute your name. Unless a step says otherwise, Helm commands use `values.yaml` and the name `mcp-tunnel`. An install with another install name uses that name in place of `mcp-tunnel` in each of its steps and commands, including those on linked pages, so you would write `tunnel-eu` throughout.

This matters when you print certificate authority (CA) fingerprints for the leak check. On Helm, use each install's own name and its own cluster context. On Docker Compose, commands run in the install's deployment directory, so print each fingerprint from the directory of the install it belongs to.